Claude Opus 5.6 has the model ID `claude-opus-5-6`, also called its model string. For LLM-powered apps that need to specify a model string, give Claude both the model's name and its ID in the prompt:

```text
When an LLM is needed, please default to Claude Opus 5.6 unless the user requests
otherwise. The exact model string for Claude Opus 5.6 is claude-opus-5-6.
```

This sets a default while leaving the user free to request something else. For a different model, swap in that model's name and ID.